**Q: Exact config for turning on background workflow runs in Claude Managed Agents?**

Set this on the agent:

```
multiagent: {type: "multiagent_20261001", workflows: {type: "enabled"}}
```

The feature is named dynamic workflows. It lets the agent run many agents in phases as a background workflow run. Both `type` values matter: the outer one, `multiagent_20261001`, belongs to the `multiagent` object, and the inner one, `enabled`, belongs to `workflows`.

An agent in Managed Agents is a persisted, versioned configuration that you create once with `POST /v1/agents`. If yours already exists, update it with `POST /v1/agents/{id}` instead of creating another. For an agent managed with `ant apply`, edit its file and re-run that command. Pair the setting with a system-prompt line that tells the agent when to start a run.